**Labeling keys "Default Workspace" in a report**

A report that tagged a Claude API key as belonging to the Default Workspace whenever its workspace ID was empty also tagged organization keys, because API version `2023-06-01` returned `null` for both kinds. Only keys in other workspaces showed an ID. On `2026-10-21` the label can be exact. Look up the workspace whose name is `"Default"` by passing `include_default=true` to the Admin API's List Workspaces call, then apply the label when `scope.workspace_id` on the key equals that workspace's ID.